**List User Profiles and Get User Profile**

List User Profiles and Get User Profile are two `GET` endpoints in Anthropic's beta User Profiles API, where a user profile represents an end customer that a platform has registered.

```
GET /v1/user_profiles
GET /v1/user_profiles/{user_profile_id}
```

The first returns the user profiles in the caller's organization, ordered newest first by default. The second takes a profile's ID in the path and returns that single profile, so the details stored for it can be checked.